**Q: Someone on my team insists that Claude's thinking and tool use are either/or. True?**

That's mistaken. Thinking (Claude reasoning through a problem before it answers) works together with tool use on the Claude API. What the combination asks of you is bookkeeping: in a tool loop, your application has blocks from Claude's responses that it must send back in the following request.

Return each assistant turn exactly as you received it, with `thinking` blocks and any `redacted_thinking` blocks in place. Keep them in the assistant message they came from, even when your loop assembles the next `user` message. A misplaced block gets this 400 error:

```text
messages.{i}.content: thinking blocks may only be in `assistant` messages
```

The fix is moving the block back to its original assistant message.